Utility scripts are pre-made executable scripts bundled in an Agent Skill, and they are worth providing even when Claude could write the code itself. They offer four advantages. A pre-made script is more reliable than generated code, and it saves tokens because the code does not need to be included in context. It also saves time, since no code generation is required, and it ensures consistency across uses of the Skill.